**Q: Claude Science made me a nice figure, but one part looks off. Do I have to describe in words where the problem is?**

You can point at it directly. After Claude runs a Claude Science analysis, it sends you figures, tables, and other files in the chat. Open the figure, click the part that you want to question or change, and write a comment for Claude. Tables work the same way: open the table, click the relevant part, and leave your comment.

Comments suit both purposes, asking about something in the result and requesting a change to it. Keep in mind that exploring results in Claude Science's interactive viewers requires opening the chat on a computer.